# Worked example: a Japanese team's four questions about Claude in Amazon Bedrock

A software company in Japan uses Claude in Amazon Bedrock. It has no private offer and no direct contract with Anthropic for that usage. Four questions come up in one week.

**An engineer has a problem and wants customer support.** Because the company uses Claude in Amazon Bedrock, the engineer takes the inquiry to AWS Support. Asking the company's AWS account manager is the other route.

**A second engineer wants input from the community.** She posts on AWS re:Post, where community-based support is available.

**A manager finds usage that nobody intended and asks for the money back.** Claude usage through Amazon Bedrock is non-refundable, so the answer is no. A further contact exists for one group: customers who have a private offer and a direct contract with Anthropic for their Bedrock usage can ask their Anthropic relationship manager for additional assistance. This company holds neither, so that path does not apply to it. Even for a qualifying customer, what is on offer is additional assistance, which is not a promise of a refund.

**The accountant asks whether Anthropic is registered for Japanese Consumption Tax.** For Japanese customers using Bedrock, Anthropic's stated position is conditional. It will register once it becomes a Japanese Consumption Taxpayer, which happens when it exceeds the legal thresholds, and the earliest this can occur is as of FY2026. The accountant records FY2026 as the earliest possible point and not as a confirmed registration date.